Delivering plugins to devices without git became an option for third-party (3P) Claude Desktop deployments on 2026-08-17. An administrator could host a `marketplace.json` whose plugins arrived as zip archives over HTTPS. Plugins that installed automatically required the manifest to be pinned with `manifestSha256`. Version 1.32352.0 introduced this as the `url` source of the beta setting `allowedPluginMarketplaces`.